**Proactive Throttling (Zoom plugin, Strategy 2)**

Proactive Throttling is the second rate-limit strategy in the rate-limiting guide of the rest-api skill, part of the partner-built Zoom plugin in Anthropic's knowledge-work-plugins GitHub repository. The idea is to watch the remaining Zoom API quota and slow down before a limit is reached. Its example function, `throttledRequest(url, options)`, reads three response headers and begins throttling once fewer than 10% of requests are left, tested as `remaining < limit * 0.1`.

```javascript
const remaining = parseInt(response.headers.get('X-RateLimit-Remaining') || '999');
const limit = parseInt(response.headers.get('X-RateLimit-Limit') || '999');
const category = response.headers.get('X-RateLimit-Category');
```